A legal operations coordinator has an email to answer and can't remember the category names that the team's drafting command expects. She wonders whether she has to look them up before starting.

She doesn't. The legal-response skill in Anthropic's Legal Productivity Plugin, which drafts templated replies to common legal inquiries, starts with a step in which Claude identifies the inquiry type. She can run the command with no argument:

```
/legal-response
```

When no type is provided, the skill tells Claude to ask what type of response she needs and to show the available categories, such as `vendor`, `nda`, `hold` or `subpoena`. The same instruction covers a type that is ambiguous: Claude is to show the categories and ask for clarification. The type matters because the next step loads the template for that kind of inquiry.